**We set up a customer-managed encryption key on our default workspace last week. I assume our older organization webhook endpoints moved under it automatically. Which field confirms that?**

They didn't move automatically, and no field reports which key protects a value. In the Claude API's organization webhooks beta, an endpoint created before your key took effect keeps its `name`, `description`, and signing secret under Anthropic's key until a request encrypts each one.

Moving all three takes two requests, each with the `anthropic-beta: webhooks-2026-10-07` header:

```
POST /v1/organizations/webhooks/{webhook_endpoint_id}
POST /v1/organizations/webhooks/{webhook_endpoint_id}/regenerate_signing_secret
```

The first is an update, which encrypts the name and description. The second replaces the signing secret and encrypts the new one. The old secret stops working immediately, so update your receiver right away.